**Q: If we connect RainFocus to Claude, does Claude get the ability to change everything in our event right away?**

It does not. In the RainFocus connector for Claude, write actions are switched on individually by your organization's RainFocus admin, tool by tool. There is a stated reason for this design: Claude "only gets the write access a given use case actually needs," in the words of the connector's listing. The listed tool names include post_room_store, post_sessionTime_store, and post_session_store alongside the get_ tools. Because enabling happens one tool at a time, the admin's decision to turn on one write action does not turn on the others.